**Does linking a customer to Claude automatically give me everything needed to keep billing them?**

Not always. When you link a customer in Claude Platform Linked billing (Claude Platform OAuth, beta), the code exchange returns their OAuth tokens and a connection ID. A connection is the record joining the customer's Claude organization to one of your user profiles. A refresh token has two extra conditions: **Offline access** must be on for your app, and the customer must have approved `billing:attribution offline_access`. If their approval lacked `offline_access`, ask them to approve again. The new approval replaces their connection and yields a refresh token, and you don't have to unlink them.